**Denied actions in auto mode caused by a gateway rejection**

In Claude Code's auto mode, an action can be denied when an LLM gateway refuses the classifier request that was checking it; Claude Code reacts this way after some rejections. These requests come from Claude Code itself in sessions that auto mode's server-side checks don't reach. An operator should let them through, and can recognize some of them by looking inside the JSON string held in `metadata.user_id` for this marker:

```
"fallback_check":1
```